A chief operating officer at a small investment firm spends part of each week watching her team read new-client paperwork by hand and then check it against the firm's screening rules. She wants to know whether a ready-made add-on for Claude covers both halves of that job.

The Operations plugin does. It is listed in the Claude marketplace at claude.com/marketplace/plugins/operations-anthropics, described as "Operational workflows: KYC document parsing and rules-grid evaluation." KYC stands for know your customer, the screening done when a client or investor is onboarded.

Two skills are included. The first, `kyc-doc-parse`, handles the document side by turning an onboarding packet into structured fields. The second, `kyc-rules`, handles rules-grid evaluation by applying the firm's grid to the parsed record. To get both, she opens the listing and selects "Add to Claude."